**Q: How does the Claude Cookbook's RAG guide decide whether a final answer is right? String matching?**

It uses an LLM judge, meaning a second model that acts as the grader. In "Retrieval augmented generation" (published July 2, 2024), the end-to-end evaluation runs over 100 questions. For each one, the judge compares the pipeline's Generated Answer with a reference Correct Answer. In the recorded run, Claude 3 Haiku wrote the answers and Claude 3.5 Sonnet judged them. The judge replies in XML, with its reasoning first and the verdict second:

```xml
<content>
<explanation>...</explanation>
<is_correct>true</is_correct>
</content>
```

The `is_correct` element holds either `true` or `false`. Expect different absolute scores if you re-run the evaluation on current models.